During a design meeting at an architecture firm, someone asks who secures the machine where a Claude agent converts drawing files. One engineer says Anthropic handles everything. Another says that since the commands run in the firm's server room, Anthropic has no part at all.

Neither view matches Claude Managed Agents self-hosted sandboxes (beta). Security for these environments follows a shared responsibility model, which Anthropic's documentation sets out under "Security model."

The architecture shows why two parties are involved. The firm runs the environment worker, the process that executes each tool call on infrastructure the firm controls. Anthropic keeps running the agent and stores skills and memory stores, while the sandbox holds a copy for the session. Tool inputs and outputs also flow to Anthropic's side so the model can decide what to do next.